**Q: Halfway through a long Claude Code session I realized the sandbox needs write access to another directory. Do I have to quit and restart after editing my settings?**

A restart isn't needed for this change. When you edit one of the `sandbox.filesystem` lists during a session, Claude Code applies the edit to the running session. Those lists are the path arrays `allowWrite`, `denyWrite`, `denyRead`, `allowRead`, and `ask`, which control what sandboxed commands can read and write.

For your case, add the directory to `allowWrite` in a settings file that the session loads:

```json
{
  "sandbox": {
    "filesystem": {
      "allowWrite": ["/tmp/build"]
    }
  }
}
```